`organization_id` is a query parameter accepted on any `GET` endpoint of the Claude Enterprise Plugins API. It names the linked organization to read, meaning another organization under the same parent, and works with a `read:org_audit` or `read:compliance_org_data` key created for all linked organizations. The value is the organization UUID shown in claude.ai's settings, or its `org_`-prefixed form. Writes do not accept `organization_id`.